**Where do I find the arguments Claude passed to a tool in OpenTelemetry?**

They are in `gen_ai.tool.call.arguments`, an attribute of the tool spans that the Claude API and the Anthropic SDK emit: `anthropic.tool_use`, `anthropic.mcp_tool_use` and `anthropic.custom_tool_use`. It holds the `input` of the tool use and is one of the Content attributes.

Its type is `string`, not a nested object. The string is JSON that follows the OpenTelemetry `ToolCallArguments` schema, so parse it before you read individual fields. The tool's output is in a different Content attribute, `anthropic.tool_result.content`.